**Why `end_turn` differs from other stop reasons**

`end_turn`, as the `stop_reason` of a `session.status_idle`, comes with an ordering guarantee in Claude Managed Agents (beta). When a dynamic workflow run ends, the server sends the agent an ending notice, and the session emits no `end_turn` idle until the agent has read it. That hold is what lets a client use the idle, with no run open, as a completion signal. No such guarantee attaches to `requires_action`, `budget_reached` or `retries_exhausted`: those idles reveal nothing about whether the notice was read.